`runs[]` is the array of individual run results in `benchmark.json`, the Benchmark mode output of skill-creator in Anthropic's claude-plugins-official repository. Each entry has `eval_id` (a numeric eval identifier), `eval_name` (a human-readable name that the viewer uses as a section header), `configuration`, `run_number` (an integer: 1, 2, 3...) and a nested `result` object. The schema example also gives a run its own `expectations`, each with `text`, `passed` and `evidence`, and its own `notes`.

```json
"expectations": [
  {"text": "...", "passed": true, "evidence": "..."}
],
"notes": [
  "Used 2023 data, may be stale",
  "Fell back to text overlay for non-fillable fields"
]
```